`agent_toolset_20260401` in Claude Managed Agents takes domain filters inside its `configs` array, one entry per web tool. In this configuration, `default_config` sets the `auto` permission policy, `web_search` gets an allow-list and an approximate user location, and `web_fetch` gets a block-list and a cap on fetched text.

```json
{
  "type": "agent_toolset_20260401",
  "default_config": { "permission_policy": { "type": "auto" } },
  "configs": [
    {
      "type": "web_search",
      "name": "web_search",
      "enabled": true,
      "allowed_domains": ["docs.example.com", "arxiv.org"],
      "user_location": { "type": "approximate", "country": "US", "timezone": "America/Los_Angeles" }
    },
    {
      "type": "web_fetch",
      "name": "web_fetch",
      "enabled": true,
      "blocked_domains": ["ads.example.com"],
      "max_content_tokens": 50000
    }
  ]
}
```